When a quote request gives the same requirement in two different ways, it can be tempting to take whichever value appeared later or whichever is stricter and move on. Neither choice is allowed to happen quietly, since a requirement stated two ways needs a decision. The instruction, worded "Never silently resolve an ambiguity — not to the later value, not to the stricter one," is given to Claude by the customer-inquiry-intake skill in the Claude for Manufacturing plugin.